**Q: Agents only reach the MCP endpoints I configured as operator, correct? So opening a port on an allowed host is low risk?**

That assumption is unsafe. On a self-hosted Claude Managed Agents server, any person who can save an agent or start a session can make the server send MCP requests to any path on the hosts and ports you allow. If a service on one of those ports trusts requests from your network, it becomes reachable that way, so never allow such a port.

When you configure workload authorization grants (beta), you list MCP server addresses in `urls` under `agent_identity.wag.authorization_servers`. That setting does not limit these requests, so don't count on it to protect other paths.